Claude Desktop gateway single sign-on has three prerequisites. The first is an LLM gateway that can validate JSON Web Tokens and that meets the gateway requirements; LiteLLM, Kong, Envoy, and Azure API Management all support this validation. The second is admin access to the identity provider, used to register a new application. That provider can be Microsoft Entra ID, Okta, or another OpenID Connect provider that doesn't require a client secret. The third is a way to push managed configuration to user devices, which is the organization's existing MDM.